**Q: Got CSVs, want reports. Does the Claude Cookbook have a data analyst example, ideally one my team can use from Slack?**

It has two, both built on Claude Managed Agents and published in April 2026.

"Build a data analyst agent with Claude Managed Agents" turns a CSV into a narrative HTML report with interactive charts, using a sandboxed environment and file mounting.

"Build a Slack data analyst bot with Claude Managed Agents" is the one for your team. Someone mentions the bot with a CSV, and it replies in the thread with an analysis report. It handles multi-turn follow-ups on the same session, so people can keep asking questions after the first report arrives.